Bug reports for an open-source date-parsing library are piling up, and its one volunteer wants a helper that can open the relevant file, change it and check whether the test suite still passes.

That job matches the coding agent pattern on Claude Platform, which pairs two Anthropic-provided tools. The text editor tool reads and modifies files. The bash tool runs tests and build commands. Together they support the canonical software-development loop: inspect the code, make an edit, run the tests, repeat.

```json
{
  "tools": [
    { "type": "text_editor_20250728", "name": "str_replace_based_edit_tool" },
    { "type": "bash_20250124", "name": "bash" }
  ]
}
```

The text editor's name in the Claude API request is `str_replace_based_edit_tool`. Both tools are client-executed, so the volunteer's own application controls which files and commands are accessible. For untrusted code, such as outside contributions, add a constrained working directory and a command allowlist.